# Code review: a Compliance API worker that drops IDs on any 404

This Python function belongs to a worker that fetches queued IDs from Anthropic's Compliance API. `status` is the HTTP status code and `body` is the parsed JSON response.

```python
def should_drop(status, body):
    return status == 404
```

**Comment 1: a missing key would empty the queue.** A request sent without an accepted credential usually gets a 404 `not_found_error` reading only `Not found`, the same response a nonexistent path gets. It says nothing about the ID. A 401 check will not catch it: a Compliance Access Key or Console Admin API key that fails to authenticate does return 401 on every endpoint, but an absent key yields the 404 on most.

**Comment 2: project files change IDs.** A file with a `claude_proj_file_...` ID receives a new ID every time it is saved. The older ID usually returns `No file is found with the provided id.` while the file still exists. Look up the current one with `GET /v1/compliance/apps/projects/{project_id}/attachments`.

**Comment 3: generated files and artifacts need one shared branch.** The metadata endpoint says `Generated file not found`, and the content endpoint says `Generated file content not found` or `File content not found`. Both can also return `File not found` or `Chat conversation not found`, and both artifact endpoints say `Artifact version not found`. One fix covers them all, starting with a lookup of the originating chat.

```python
def route_404(resource_id, body):
    if body["error"]["message"] == "Not found":
        return "check_key_and_path"
    if resource_id.startswith("claude_proj_file_"):
        return "list_project_attachments"
    if resource_id.startswith(("claude_gen_file_", "claude_artifact_version_")):
        return "look_up_chat"
    return "investigate"
```

The first branch compares message text, which might be reworded over time. Only status codes and `error.type` values are contractual.